At the bottom of his grant reports, Dmitri has been adding the line "AI was used in preparing this document." A colleague at his environmental nonprofit points out that it tells readers almost nothing about what the AI did. Dmitri agrees but is unsure what a better note would look like.

"Writing an AI diligence statement" on Claude Academy teaches this skill. An AI diligence statement is a disclosure of AI use in one's work, and the resource shows how to make such disclosures transparent and specific. Dmitri can open it from the AI Fluency collection, where it appears in the "Understand how AI behaves" group. Diligence is also one of the four parts of the 4D framework, alongside Delegation, Description, and Discernment, which "AI Fluency: Framework and foundations" teaches.